**Does Claude Desktop let an admin supply a login hint for Vertex OAuth sign-in, and where would it go in a JSON config?**

It does, starting with Claude Desktop v1.12603.0 (2026-06-11). That release added `inferenceVertexOAuthLoginHint`, a string managed configuration key that holds the Vertex OAuth login hint. Use this name when deploying through MDM, by plist or registry.

The JSON name drops the Vertex and OAuth parts. For a local file or bootstrap remote configuration, write it as `loginHint` under `inference.credential`, filling in the placeholder:

```json
{
  "inference": {
    "credential": {
      "loginHint": "<string>"
    }
  }
}
```